**Finding out which prompts an MCP server offers (Python)**

To show a user the prompts a Model Context Protocol (MCP) server provides, a Python client has to ask the server through its session. The session's reply is a result object, and the list the client wants sits in that object's `prompts` field. Wrapping the request and the field access in one async method gives the rest of the application a plain `list[types.Prompt]`. That wrapper carries the same name as the session call it awaits, `list_prompts`:

```python
async def list_prompts(self) -> list[types.Prompt]:
    result = await self.session().list_prompts()
    return result.prompts
```